**If Claude already auto-detects languages, isn't spelling them out in the prompt redundant?**

Not quite. Claude can detect the target language by itself, but explicitly stating the input and output languages you want makes results more reliable. A line such as "The user writes in Indonesian; respond in Indonesian" removes the need for inference. Fluency is a separate thing you can ask for: prompt Claude to use "idiomatic speech as if it were a native speaker." The two instructions fit together in a system prompt:

```
Respond in Indonesian. Use idiomatic speech as if you were a native speaker.
```

Both practices are general guidance for Claude's multilingual support, which every Claude model has.